Before approving a new debugging tool, a QA manager asks where its recordings come from and how much detail an agent would really get. A blurry approximation of the screen would not help her testers reproduce anything.

For Subtext, the session replay product built for AI agents, the capture comes from Fullstory. Subtext's Claude marketplace listing calls that capture "best-in-class," which is the listing's own description. It names four parts: Fullcapture behavior, pixel-perfect screenshots on demand, DOM diffs (comparisons of the page's element structure), and windowed console and network context.

An agent investigating one of her team's bug reports can therefore request a screenshot, compare DOM state, and read console and network activity. For more detail, she can read the Subtext documentation at https://subtext.fullstory.com/docs/introduction.